The Files API, the Batch API and the Skills API on Claude Platform each create resources that are scoped to a workspace: files, Message Batches and Skills respectively. A workspace is one division of an organization's API usage, such as a project, environment or team. Once one of these objects exists, only requests running in its workspace can access it, even if another workspace belongs to the same organization.